An eval made only of prompts a developer remembers will overweight whatever stood out to them and underweight what users send most often. Five to ten recalled examples are still useful as a starting seed that other cases build on. For this reason `/claude-api build-eval`, the workflow for evaluating Claude-powered applications, places hand-written examples third, to be used after production logs and after bug reports or support tickets.